**How to review event handling and state in a Zoom Contact Center web integration**

These review steps draw on the Contact Center web troubleshooting guide in the Zoom plugin, a partner-built plugin for Claude kept in Anthropic's knowledge-work-plugins GitHub repository. They cover three faults that come from how an application's own code listens for events and stores data.

1. **Find every call to an SDK method and check what triggers it.** Calls that run ahead of the readiness event are the cause that the guide gives for `zoomCampaignSdk` being undefined. Rearrange the code so that it waits for `zoomCampaignSdk:ready` first and calls SDK methods afterward.

2. **Inspect the postMessage listener used for Smart Embed.** Look at how it filters incoming messages by origin and by type. When that filtering is missing, or present but incorrect, Smart Embed events are not received. The guide prescribes strict message handling, and it adds a second duty: the integration must respond to the required init and search events.

3. **Check how engagement state is keyed.** If the application stores its state under a global key, engagement data gets overwritten. The guide identifies the correct key as `engagementId`, the identifier of an engagement. Change the storage so that state is persisted per engagement key, and make sure it is also restored per engagement key, since the guide's fix names both operations.

A quick way to map a bug report onto these steps is by its symptom. An undefined `zoomCampaignSdk` points to step 1, absent Smart Embed events point to step 2, and overwritten engagement data points to step 3.